Hoping to sidestep a rejected call, a developer of a solar-panel quoting tool rewrites the agent's sandbox script to authenticate with an access token instead of an API key. His reasoning is that the new limits only mention keys.

The reasoning doesn't hold. The Claude API restrictions on cloud sandboxes with `limited` networking in Claude Managed Agents (beta, header `managed-agents-2026-04-01`) are not confined to API keys. Claude API access tokens and other Claude credentials can also fail on the restricted calls, so a different type of credential is no dependable escape.

The fix is the same as for a key: move the call out of the sandbox. If that isn't possible, he can check whether the organization that owns the credential can be trusted. He must not replace another organization's key with an API key or an access token from the organization that runs the session.